Below-level students in a differentiated science lesson are meant to build the explanation themselves, so their scaffold for a CER (claim, evidence, reasoning) is a sentence support and never the finished explanation. Earlier steps get help too. Structured observation prompts and annotated diagrams let students make sense of what they observe, while a guided data table or a partial model template that they populate carries them from observation to a data representation. All three supports are mandatory under Rule R3 of the science reference used by the `k12-lesson-differentiation` skill in anthropics/k12-teacher-skills.